Chrome DevTools MCP has a slim mode, which its Claude marketplace listing says "is available for lighter, basic browser tasks". The plugin as a whole lets a coding agent control and inspect a live Chrome browser, and it provides 29 tools spanning browser automation, performance profiling, network analysis and debugging. Slim mode is the option the listing offers when the task is a basic one.